A retired schoolteacher named Walter has been reading lessons on Claude Academy, Anthropic's free learning site, while signed out, and keeps a paper list of where he stopped because the site never remembers. He assumes the fix requires a subscription or a company login. It requires neither. Signing in to Claude Academy with a Claude account is what stores progress and lets a learner earn completion badges, and a free account is enough. Walter has no employer, and that doesn't matter: a work account isn't needed, and a personal Claude account works. He creates a free account at claude.ai, clicks "Sign in" on Academy, approves the authorization, and from then on his progress is saved.